**Trusted servers, checked results, protected keys**

A client that launches a server from a command-line argument should run only executable commands and servers it trusts. Structured results returned by tools should be checked against each tool's declared output schema. API keys belong in a `.env` file or in environment variables, kept secure. The Rust version of the Model Context Protocol (MCP) "Build an MCP client" tutorial lists these three points as its security best practices.